**Brevo Skills – Automations.app: the campaign and automation skills**

Brevo Skills – Automations.app is a plugin listed in the Claude marketplace. According to its listing, it bundles 12 Brevo skills, each named for the job it does. Together they cover contact consent, segments, email campaigns, automation, double opt-in, transactional email, testing, reporting and deliverability. Three of the twelve deal with preparing messages and deciding how they go out.

**Drafting.** The `brevo-campaign-drafts` skill drafts a Brevo email campaign or newsletter. Its draft comes with audience criteria, a subject, preview text, merge fallbacks and a pre-send review. A merge fallback is the text that stands in when a personalized field has no value for a recipient.

**Testing.** An A/B test compares versions of a message to see which performs better. The `brevo-ab-testing` skill designs such tests for Brevo email campaigns and chooses appropriate success measures. The listing also credits it with a restraint: it avoids declaring winners from noisy data.

**Automating.** The `brevo-automation-workflows` skill plans Brevo automations. A plan covers verified triggers, delays, splits, re-entry, exit rules and a suitable messaging channel. In plain terms, it settles what starts the workflow, where the workflow waits or branches, whether a contact can go through it again, when a contact leaves, and how the message is delivered.

The verbs in the three descriptions mark out each skill's role. One skill drafts a campaign, the second designs a test for campaigns, and the third plans an automation.